A volunteer maintainer of a community library's lending software has just finished a feature with an AI agent. He has two separate doubts: whether the code is up to standard, and whether it does what the written plan asked for.

The Matt Pocock's Skills plugin, listed in the Claude marketplace, covers both doubts with one skill:

```
/code-review
```

The listing calls this a dual-axis review. The two axes are standards and spec compliance, so the review checks the code against standards and also checks it against the spec. It is one of the structured practices that the plugin says it enforces in place of "vibe coding".

Other skills in the collection relate to the second axis: `/to-spec` turns a conversation into a formal spec, and `/implement` builds from specs with test-driven development. The maintainer runs `/setup-matt-pocock-skills` once per repo before using them.